A colleague pastes "ENG-123" into a chat, and Dmitri, who builds internal dashboards, wonders whether he must first translate that code into a long internal ID before his tool can fetch the task from Linear.

He does not. Per the linear-api skill's reference in Anthropic's claude-tag-plugins repository, the Linear GraphQL API's `issue` field fetches one issue by either its UUID or its human identifier, so `issue(id: "ENG-123")` works as written.

For the dashboard's lists, other reads apply. `issues(filter, orderBy, first, after)` lists issues across the whole workspace. The caller's own work comes from `viewer { assignedIssues(...) createdIssues(...) }`. Narrower scopes are available through `team(id) { issues(...) }`, `project(id) { issues(...) }` and `cycle(id) { issues(...) }`, which give per-team, per-project and per-cycle lists.